**I'm new to Claude Managed Agents and don't know where to begin. Can Claude Code get a first agent set up for me?**

Yes. Claude Managed Agents (beta) is the Anthropic-hosted surface for server-managed stateful agents, and the `claude-api` skill in Claude Code includes an onboarding subcommand for it:

```text
/claude-api managed-agents-onboard
```

It scaffolds the agent through an interview. Along the way it teaches the mental model, which is the difference between Agent configs and Sessions. It also templates a config for your agent, configures the environments and tools, and puts the session loop in place. The output is code in your language that you can run.